A delegation instruction tells Claude Opus 5 when to hand work to a subagent, a helper agent launched by the main one. Claude Opus 5 delegates more readily than prior models, so a harness that supports subagents can include wording like this in its prompt:

```text
Delegate to a subagent only for large tasks that are genuinely independent and parallelizable, such as a wide multi-file investigation. Do not delegate work you can finish yourself in a handful of tool calls, and do not use subagents to verify or double-check your own work. If one subagent can complete the task, use one rather than several, and keep spawn counts low.
```